**Five mistaken beliefs about managing Claude Files API files in TypeScript**

The Claude Files API stores uploaded files so that Messages API requests can refer to them by ID. Each belief below is wrong for the Claude API TypeScript SDK.

**"File management still needs a beta header."** The Files API is out of beta. The methods `list`, `retrieveMetadata`, `delete` and `download` all sit on `client.files` and take no beta header, provided that `@anthropic-ai/sdk` is version 0.119.0 or later.

**"It works wherever Claude runs."** The Files API is unavailable on both Amazon Bedrock and Google Vertex AI.

**"Uploads disappear on their own after use."** A file stays in storage until it is deleted or until it reaches its optional expiry, a time limit that can be set at upload. Removing it is an explicit call:

```typescript
await client.files.delete("file_011CNha8iCJcU1wXNR6q4V8w");
```

**"Cleaning up costs money, and sending a stored file to a model doesn't."** The reverse is true. Upload, `client.files.list()` and `client.files.delete()` carry no charge, whereas file content used in messages is billed as input tokens.

**"Awaiting `download` yields the bytes."** The call resolves to a response object. Extracting the bytes takes another awaited step:

```typescript
const response = await client.files.download("file_011CNha8iCJcU1wXNR6q4V8w");
const content = Buffer.from(await response.arrayBuffer());
```

Only after `response.arrayBuffer()` resolves does the program hold data that it can write or process.